**If I turn off connectors for Claude Code artifacts, does chat get affected too?**

*Here's my worry. Our engineers publish artifacts (live web pages) from Claude Code, and our analysts make artifacts in regular claude.ai conversations. I'd like to change the connector setting, but I don't want to surprise the analysts.*

Warn them first, because one setting covers both groups. The **Enable artifact connectors** toggle, which an Owner on a Team or Enterprise plan finds under **Organization settings > Capabilities** in claude.ai, governs connector calls from artifacts published by Claude Code. The same toggle governs connector calls from artifacts created in claude.ai conversations. Changing it therefore applies to your analysts' pages as well as your engineers' pages.